Enterprises in technology, financial services and healthcare make up one group of customers, and startups entering new markets make up another, for a localization platform whose earlier audience was developers and product managers. The company that made this shift is Lokalise, which helps businesses deliver content in multiple languages. Its case study on claude.com describes the change as an evolution in whom the platform supports.